**Briefing: Cards and Requests Through Qonto MCP**

*Subject.* Qonto MCP connects a user's Qonto business account to Claude. This briefing covers the part of its Claude marketplace listing that concerns cards and team requests.

*What Claude can do.* After the user connects Qonto MCP, Claude can manage cards of three types in the account: debit cards, virtual cards, and flash cards. Claude can also handle expense requests made by the team.

*Card tools.* The listing names four tools with "card" in their names. They are `create_card`, `change_card_status`, `get_card_iframe_url`, and `create_card_request`.

*Request tools.* Four tools in the listing have "request" in their names. Two of them, `approve_request` and `decline_request`, name a decision on a request. The other two, `create_card_request` and `create_multi_transfer_request`, name the creation of one. The tool `create_card_request` belongs to both groups, and it is listed separately from `create_card`.

*Access condition.* The Qonto listing states that each action Claude takes through Qonto MCP runs with the access the user already has in the Qonto app. That statement covers every action, so it applies to approving or declining a request and to creating a card or changing its status just as it applies to the plugin's other tools.